**Q: I keep seeing Norton mentioned as something you can add to Claude. What does it actually do?**

Norton has a plugin in the Claude marketplace, listed under the tagline "Verify scams from web & email". According to Norton's listing, the plugin brings real-time, AI-powered scam detection directly into your conversations with Claude, so the check on something suspicious happens in the chat you already have open. The listing says this detection is backed by the Norton Genie AI assistant. These are Norton's own descriptions of its plugin, as they appear on its marketplace page.